The install name of a Claude Enterprise MCP tunnel stack is assumed to be `mcp-tunnel` in the steps for replacing a connect token. An install with another name uses that name in place of `mcp-tunnel` in every step and command. Three more defaults apply unless a step says otherwise. Helm commands use `values.yaml`. Docker Compose commands run in the install's deployment directory. Installs managed with Argo CD or `kubectl apply`, Kustomize included, follow the Helm instructions wherever their tool has none of its own.